`agent-memory-2026-07-22` takes the place of `managed-agents-2026-04-01` on Claude API memory store calls; it is not added on top of it. Memory stores are the beta Claude Managed Agents resource that preserves an agent's information between sessions. A call to a store endpoint, such as `DELETE /v1/memory_stores/{memory_store_id}/memories/{memory_id}`, that carries both values fails with a 400 error. Session endpoints are a separate case: they use `managed-agents-2026-04-01`, and that includes attaching a memory store to a session.